**I figured Claude apps gateway policies were only for interactive sessions. Do `claude -p` runs and Agent SDK sessions skip them? And what happens if the gateway is down?**

They don't skip them. Any Claude Code session that uses a gateway sign-in receives the managed policies defined in the gateway's `gateway.yaml`. That covers non-interactive `claude -p` runs and Agent SDK sessions just as it covers a developer typing in a terminal.

As for an outage: a signed-in session that can't reach the gateway at startup exits with an error. Scripted `claude -p` jobs and Agent SDK sessions on a gateway sign-in therefore depend on the gateway being reachable when they launch.